`.stopSequences(JsonValue.from("STOP"))` shows how the Anthropic Java SDK accepts a value outside a parameter's documented type. The Claude API documents a list for this parameter, and the call supplies a string for illustration. The pattern is general: give a `JsonValue` to the builder method of a documented JSON body parameter or property when the value is undocumented or unsupported by the SDK. On a Messages request, `model`, `maxTokens`, and a non-null `thinking` value are excluded.

```java
import com.anthropic.core.JsonValue;

MessageCreateParams params = MessageCreateParams.builder()
    .maxTokens(1024L)
    .addUserMessage("Hello, Claude")
    .model(Model.CLAUDE_OPUS_5_6)
    .stopSequences(JsonValue.from("STOP"))
    .build();
```